Availability to the organization is required only for Plugins being newly added to a Claude Tag Bundle. Keeping a Plugin that is already in the Bundle is always allowed. This rule governs the request that replaces a Bundle's Plugins in Anthropic's beta organization API, `POST /v1/organizations/claude_tag/bundles/{bundle_id}/plugins`, known as Update Bundle Plugins.